A teaching assistant expects a whole lab group to open new agent conversations within the same minute. She wants more containers waiting in advance, and a way to see what is ready right now.

In the Kubernetes tier of the Claude Agent SDK hosting cookbook, each session gets its own pod, and pods take 10–30 seconds to start. The gateway, the service that creates pods and routes traffic to them, therefore keeps a standby pool of warm pods that new sessions can claim instantly. The number it keeps ready is set by `STANDBY_POOL_SIZE` in the `agent-config` ConfigMap.

To see the pool's current state, she calls the gateway's `/api/pool` endpoint:

```bash
curl http://localhost:8080/api/pool -H "Authorization: Bearer $ALICE_TOKEN"
```

`ALICE_TOKEN` is one of the demo tenant tokens printed by `kind-quickstart.sh`. Any valid tenant token works for this call.